# Worked example: Agent Proxy and runners in one Kubernetes cluster

A platform team already runs its self-hosted Claude Code runners in Kubernetes and wants the self-hosted Agent Proxy, a public beta, in the same cluster. A pod is permitted only if nothing else reads the proxy's secrets and nothing else changes the proxy, and both must be settled before a key enters a Secret.

The team starts with read access. Setting aside the cluster's own controllers and administrators, no workload or account in any cluster, and no identity one of them can obtain, may read the Agent Proxy key or the proxy's Secrets. None may acquire the cloud identity of the proxy or its node, run on that node, or reach its disk. The audit finds that the network plugin can read Secrets in every namespace, a default that add-ons can have. The team removes its access to the proxy's Secrets, then confirms the second condition. Had either stayed unconfirmed, the proxy would go on a Linux VM and its key would never be placed in this cluster.

Since the runners share the cluster, the team adds an admission policy. It refuses any pod in the runners' namespace that targets the proxy's nodes.

The runner pods come next. A session runs as the runner's user, so it can read the runner's starting secret and possibly its environment and files. That secret and some session tokens work without the proxy, so the team keeps the runner egress rule applied and limits runner privileges, secrets and host access. It blocks DNS and the cloud metadata server for the pods that sessions run as, and tests these paths, because some network plugins still let a pod reach its own node.